**I'm reading `web_search.user_location` from Anthropic's Terraform data source `anthropic_beta_agent`. I assumed `country` would be a full name and `timezone` a UTC offset. Have I got that right?**

Neither assumption holds. In the `anthropic_beta_agent` data source of the Anthropic Terraform provider, `country` is a two-letter ISO 3166-1 country code in uppercase, and `timezone` is an IANA timezone identifier such as "America/Los_Angeles".

The two fields that carry names are `city`, which is a city name, and `region`, which is a region or state name. All four are read-only Strings under `tools.agent_toolset_20260401.configs.web_search.user_location`, the approximate user location that serves to localize search results for the Managed Agents agent being retrieved.